Stereo audio from Zoom RTMS works only with the OPUS codec, a restriction the Zoom plugin's `@zoom/rtms` SDK Quickstart flags for the `channel` parameter, where stereo is 2 and mono is 1. Four sampling frequencies are offered, 8kHz, 16kHz, 32kHz and 48kHz, numbered 0, 1, 2 and 3 in that order. The number goes in `sampleRate`, so 48kHz is written `sampleRate: 3`. Both settings are passed to `client.setAudioParams`.